# How to find your Claude Code mod's missing row above the prompt

The band is the area above the Claude Code prompt where mods draw, and every mod that draws there gets a row of its own (releases before v2.1.323 used one shared drawing instead). When another mod's row appears and yours doesn't, there are three causes to check: the tree your `ui.render` hook returns doesn't validate, the rows together exceed a limit, or another mod hides or draws over your row. These steps separate them.

1. **Get a debug log.** Start the session with debugging on:

   ```bash
   claude --debug
   ```

2. **Look for a validation failure.** Search the log for `ui.render hook skipped` and for `does not validate`. A match points to an invalid tree, and the line names the thing to fix.

3. **Look for a size problem.** Search for `past the limits of the band`. All the rows share the limits of a single tree, which means other mods' rows count against the same total as yours. Draw a smaller tree, or ask the authors of the other mods to shrink theirs.

4. **Test for interference.** If none of the three searches matches anything, turn off the other mods one at a time and check the band after each. When your row returns, the mod you just turned off was hiding it or drawing over it. Ask that mod's author to change it.